The MongoDB Atlas plugin for Claude can build streaming pipelines. It creates, monitors and manages three kinds of Atlas Stream Processing resources: workspaces, connections and processors. Four tools in the plugin's marketplace listing carry the streams prefix:

```
atlas-streams-build
atlas-streams-discover
atlas-streams-manage
atlas-streams-teardown
```

The listing names this capability "Build streaming pipelines" and places it among the plugin's key features.